A freelance bookkeeper spends the first days of every month checking that her clients' records agree with what their banks show. The job leaves little room for error, so she wants to know whether anyone has really done it with Claude.

The task is called reconciliation: the monthly work of matching books to bank activity, which depends on accuracy. On December 8, 2026, Anthropic reported that customers of QuickBooks in Claude, built in partnership with Intuit, had completed more than 120,000 reconciliations. That count is Anthropic's, as of that date. With the QuickBooks in Claude plugin, a user asks Claude to reconcile accounts against bank statements, then reviews and approves the changes before they are saved. The resulting actions are recorded in QuickBooks.